**Q: New to this. I want Claude to actually implement things from PR comments and maybe run a report on a timer. What do I use?**

Use the Claude Code GitHub Action, `anthropics/claude-code-action@v1`. It is meant for custom CI jobs that go beyond review: implementing changes from a comment, running scheduled reports, or anything else you would normally write a GitHub workflow for. The action runs the agent on PR comments, on scheduled jobs, and on any GitHub event.

You wire it into a workflow yourself, unlike Code Review, the managed service that only posts review findings. While the action runs, you can watch it move through its steps in the Actions tab, just as you would with any other GitHub workflow.